`GetMeetingParticipantsController()` is the first call in Step 3 of the raw video capture guide for the Zoom Windows Meeting SDK, part of the partner-built Zoom plugin in Anthropic's knowledge-work-plugins repository. Called on `meetingService`, it returns an `IMeetingParticipantsController*`. That controller's `GetParticipantsList()` returns an `IList<unsigned int>*` of user IDs, read with `GetCount()` and `GetItem(index)`. The example returns early when the controller is null or the list is null or empty.

```cpp
IMeetingParticipantsController* participantsCtrl =
    meetingService->GetMeetingParticipantsController();
if (!participantsCtrl) return;

IList<unsigned int>* participantList = participantsCtrl->GetParticipantsList();
if (!participantList || participantList->GetCount() == 0) return;

uint32_t userId = participantList->GetItem(0);
```